An insurer's compliance lawyer has four tools on her desk: a pricing model for life cover, an exam proctoring service for staff training, a shift-allocation system and a heating network controller for a client. She needs to see which activities Europe's high-risk list actually reaches.

The ai-governance-legal `/ai-inventory` skill in anthropics/claude-for-legal spells out four of the EU AI Act Annex III areas in its summary, to be verified against the current text. Critical infrastructure covers digital infrastructure, road traffic, and supply of water, gas, heating and electricity. Education covers access, evaluation, proctoring and monitoring prohibited behavior. Employment covers recruitment, selection, promotion, termination, task allocation, monitoring and performance. Essential services cover public benefits, credit scoring for individuals, risk assessment and pricing for life/health insurance, and emergency dispatch.

A match sets the tier to `high_risk`, with the area and subsection recorded.